# What PHP developers should know about refusal fallback

The PHP SDK for Claude includes `RefusalFallbackMiddleware`, a beta component that retries a refused request on the fallback models you list. PHP departs from the other languages in several places.

**Two cloud clients are out of reach.** Only Create a Message calls in the beta namespace are handled, whether they stream or not, and anything else passes through as it is. PHP's clients for Amazon Bedrock (`bedrock-mantle`) and Microsoft Foundry don't have that namespace, so they need a hand-written retry.

**State has two entry points.** After `new BetaFallbackState()`, supply the object either as the `fallbackState` request option, as TypeScript does, or as the constructor's `state`.

**The credit beta is fixed.** PHP, like Go, always sends `fallback-credit-2026-07-01`. The `betas` option that lets Python, TypeScript, C#, Java and Ruby replace this default, or empty it and give up credit tokens on refusals, doesn't exist in PHP.

**There is a hook before each retry.** `onFallback` is unset by default. When you provide it, it is called ahead of every retry with three things: the refused message, the entry about to run, and that entry's index. TypeScript's callback, `onError`, serves another purpose. It reports a streamed refusal that reached your code, with a `kind` of `no_credit_token`, `chain_exhausted` or `request_failed`, and by default it logs.

**A 400 error gets a second attempt.** If a non-streaming retry carried a credit token and came back with a 400, PHP sends it once more without the token before raising. Go does the same. C# repeats the retry only when the entry also sets fields other than `model`.